Freelance consultant Aiko has finished a client demo and wants to remove the agent setup she made for it. She has a terminal open and an Anthropic API key in a shell variable, and writing a program for a single removal seems excessive.

One curl command to the Claude API's Delete Environment endpoint (beta) is enough. The request goes to `api.anthropic.com`, uses the `DELETE` method, and passes the API key as a bearer token in the `Authorization` header:

```bash
curl https://api.anthropic.com/v1/environments/$ENVIRONMENT_ID \
    -X DELETE \
    -H 'anthropic-version: 2026-10-21' \
    -H 'anthropic-beta: managed-agents-2026-04-01' \
    -H "Authorization: Bearer $ANTHROPIC_API_KEY"
```

Aiko sets `ENVIRONMENT_ID` to the demo environment's ID and `ANTHROPIC_API_KEY` to her key before running it. A 200 response with `"type": "environment_deleted"` confirms that the environment was deleted.